Claude for M365, the Microsoft 365 offering that includes Claude for Excel, provides a curated subset of the Claude models: the ones that work best for Office tasks. The list in the add-in can therefore be shorter than the list in Claude.ai. The organization's model access settings also apply, and a model appears only if the user's role permits it. Connections through Amazon Bedrock, Google Cloud Vertex AI, Microsoft Foundry, or an LLM gateway are the exception, since their models come from that platform and the admin's configuration.